# Review: proposed addresses for Claude Tag Federated agent access

A teammate drafted these values before connecting gateways and authorization servers on Claude Tag's **Federated agent access** page. The comments below say which ones the console would refuse.

```text
Gateway addresses
1. https://gateway.example.com/v1
2. https://gateway.example.com:8443
3. https://gateway.example.com/
4. https://203.0.113.10
5. https://gateway.example.com

Token endpoints
6. https://auth.example.com/oauth2/token?tenant=a
7. https://auth.example.com:8443/oauth2/token
8. https://auth.example.com/oauth2/token
```

**Lines 1 to 3 fail.** A gateway address is an HTTPS host and nothing more. Line 1 has a path, line 2 has a port, and line 3 has a trailing slash. The domain name also needs at least two labels, meaning two dot-separated parts.

**Line 4 fails.** The field answers an IP address with "Enter a host name, not an IP address." The ban covers token endpoints too, and it extends to private-network names, Anthropic-owned hosts, and hosts that cloud providers use for token exchange.

**Line 5 has the right form.**

**Lines 6 and 7 fail.** Token endpoints differ from gateway addresses in one respect: they may include a path. They still can't carry a query (line 6), a port (line 7), a fragment, or sign-in details.

**Line 8 has the right form.** When entering it in the **Connect an authorization server** dialog, remember that **Token endpoint** and **Issuer URL** are each limited to 256 characters. The issuer field should contain only the issuer identifier, for example `https://auth.example.com`.

The draft also proposed registering a gateway under an internal name and selecting **Skip the check** to bypass the connection check. That won't work, because the console can't register a private address even with the check skipped. Use the public address the service answers on.